**Q: Our MCP server checks credentials when the client initializes. What changes for security once that handshake is gone?**

The check has to apply to every request. SEP-2575, "Make MCP Stateless" (a Model Context Protocol proposal created 2025-06-18, status Final), says that without a session handshake, every request must be independently authenticated and authorized. Implementations MUST ensure that removing the initialization phase does not bypass authentication. If your server verifies credentials only during `initialize`, a stateless request such as `tools/list` would never pass through that check, so both authentication and authorization need to run for each request. Beyond per-request authentication, the proposal states that it introduces no additional security concerns.